Code w/ Claude SF 2026, the San Francisco edition of Anthropic's annual developer conference, ran sessions on topics that stretched from prompting and model selection to architecting skills and scaling AI-native engineering teams. Anthropic delivered this material in three formats: live coding sessions, customer deep-dives, and hands-on tutorials.